The `client_assertion_type` and `client_assertion` fields in Sign in with Claude (Claude Platform, beta) carry a client assertion, a short-lived JWT from an identity provider that authenticates the app to `auth.claude.com`. Two kinds of app don't send them. A public client has no client assertion, so it omits both fields along with the function that would read the JWT from a file. An app that has a client secret sends `client_secret` in place of the pair.